**Q: Which field holds the generated words in Claude's raw Server-Sent Events stream? Working without an SDK.**

The words are in `delta.text`, inside `content_block_delta` events whose `delta` has the type `text_delta`. On the wire, a Claude API text chunk looks like this:

```
event: content_block_delta
data: {"type":"content_block_delta","index":0,"delta":{"type":"text_delta","text":"Hello"}}
```

There are two `type` fields to check. The outer one, `content_block_delta`, identifies the event, and the inner one, `text_delta`, identifies the kind of update. Check the inner type before reading `text`, since the same event can carry other delta types such as `thinking_delta` or `input_json_delta`. One of these events fires for each token or chunk, so join the `text` values in order to build the block named by `index`.